# A tour of Claude Code's auto memory directory

Claude Code's auto memory, the notes that Claude saves for itself between sessions, is stored locally as a small set of files:

```text
~/.claude/projects/<project>/memory/
├── MEMORY.md           # Index, one line per memory, loaded at session start
├── user_role.md        # One memory
├── feedback_testing.md # One memory
└── ...                 # Any other topic files Claude creates
```

**The path.** Claude Code works out `<project>` from the git repository. Starting a session in a subdirectory or in another worktree of the same repo leads to this same folder. For a project that isn't in a git repo, the project root is used.

**`MEMORY.md`.** This is the index, with a single line for each memory, and it is loaded when the session starts. Claude uses it to keep track of what is stored where while it reads and writes files in the folder during the session.

**The topic files.** Each one contains one memory. A `type` field in its frontmatter gives the kind of note: `user` for your role, expertise, and working preferences, `feedback` for corrections and confirmed approaches, `project` for ongoing work, deadlines, and decisions that code and git history don't reveal, and `reference` for pointers to outside information such as a dashboard.

**What happens over time.** Claude Code removes old session transcripts once the `cleanupPeriodDays` retention period has passed, but that sweep leaves the memory files alone. A note saved during a session whose transcript has since been deleted is still here. The index and topic files change or disappear only when you or Claude edits or deletes them.